The Code Modernization Playbook from Anthropic says that the journey from an initial pilot to enterprise-wide transformation typically follows a predictable pattern that organizations can plan around. It describes a phased approach that lets teams build confidence and expertise while minimizing risk. As an illustration, the playbook gives an example timeline divided into four phases: weeks 1-2, weeks 3-4, weeks 5-8 and month 3+.